The rolling marker, the cache breakpoint that the commerce-agents reference agents place on the newest persisted message, is left off a session's first call, the one made before any assistant message exists. The commerce-prompt-caching skill gives two reasons: a one-shot session would pay for the cache write and never read it, and the marker on the second call covers those messages anyway. The rule lives in `build_request_messages` and the loops' `rolling_breakpoint=` argument. For debugging, `rolling_conversation_cache` turns the marker off.